**A 503 from `/readyz` caused by a refused key**

Run the readiness check on the machine of Claude Code's self-hosted Agent Proxy, as the proxy's account:

```
curl http://127.0.0.1:8081/readyz
```

A 503 can mean that Anthropic isn't accepting the proxy's credential, the Agent Proxy key, because it has been revoked, has expired, or is incorrect. With no suspicion of a leak, the fix is a replacement key followed by a proxy restart. A key that might have leaked goes through the leaked-key response procedure instead.